Staying off a Zoom meeting's participant list while still receiving its media is possible because the service never joins as a visible participant. It subscribes to the meeting's media streams through WebSockets and only reads them. The partner-built Zoom plugin in Anthropic's knowledge-work-plugins repository calls these invisible, read-only services RTMS bots, after Zoom's Real-Time Media Streams, and its RTMS bot guide covers how to build them.